Rerunning yesterday's prompt through the Claude API, with every input unchanged, might not return yesterday's text. Developers who want repeatable results may look to the parameter that governs randomness in a model's predictions, which is called temperature. Turning it down moves output toward the most probable phrasing and answers, yet the value 0 still carries no guarantee of a match between calls. The name for this behavior is non-determinism, and users might meet it whether Anthropic or a third-party cloud provider runs the inference.